**Sign-in works in the browser but fails from the terminal**

A game studio's build engineer connects to the studio's remote MCP server in claude.ai without trouble. From Claude Code, the studio's authorization server rejects the redirect at the end of the OAuth sign-in. Its rules ignore the port number for `127.0.0.1` but demand an exact port for `localhost`.

Claude Code uses a loopback redirect, meaning the sign-in returns to an address on the user's own machine. That redirect needs a port-agnostic match, one that accepts the address whatever the port number is, for `localhost` as well as `127.0.0.1`. This is one of the points where Claude's OAuth client is stricter or more specific than the MCP authorization specification.

The fix belongs on the authorization server: the studio relaxes the port comparison for `localhost` so that both loopback hosts match on any port.